A university IT developer has just generated `ca.crt` and `ca.key` for a tunnel that links a course catalog MCP server to Claude Enterprise. Now the Docker Compose stack has to use that certificate authority (CA), following the MCP tunnel "your own CA" option.

First, with an Owner, add the CA to the tunnel. In `docker-compose.yaml`, replace the setup service's `--register-ca` line:

```yaml
      - --ca-dir=/data/own-ca
```

From the deployment directory, copy the files and run setup:

```bash
sudo install -d -m 0700 -o 65532 -g 65532 data/own-ca &&
  sudo install -m 0400 -o 65532 -g 65532 /path/to/ca.crt /path/to/ca.key data/own-ca/ &&
  docker compose run --rm -T setup
```

Once the log ends with `init completed successfully`, move the original `ca.key` to a secrets manager. The copy in `data/own-ca` stays, since setup reads it.